**What has Anthropic tested for agent memory on a Mac?**

One combination is on record as tested: macOS 26.7.1 with the `ant` CLI worker. The procedure it covers readies a Mac to mount memory stores for self-hosted Claude Managed Agents sessions, a beta feature. First comes the directory `/System/Volumes/Data/mnt/memory`, owned by the account the worker runs as. An `mnt` entry in `/etc/synthetic.conf` follows, and `apfs.util -t` then turns that entry into a link. Last, `ls -ld /mnt /mnt/memory` verifies the outcome before the worker starts. Together these four steps, done with administrator rights, are the macOS host setup.